**Q: I'm new to this. Once I have the CrowdStrike Falcon Fusion plugin, what do I do, and what does Claude do?**

Your part is to describe the workflow you want to build, in natural language. With the CrowdStrike Falcon Fusion plugin from the Claude marketplace, Claude takes the remaining steps in order. It searches the action catalog for the right platform actions and resolves their IDs and parameters. Next it authors the workflow YAML with correct trigger configuration and CEL expressions, then validates it. Finally, it imports the workflow to your CID and releases it for execution.